An open-source maintainer writes a script that clones a repository into a fresh directory and starts Claude Code on a task there unattended. Typed by hand in a terminal, the command works after he answers a prompt. In a new directory from the script, it exits with `Workspace not trusted`.

```bash
claude --bg "investigate the flaky SettingsChangeDetector test"
```

The `--bg` flag starts a background session, listed in agent view (`claude agents`, in research preview), and it respects workspace trust. From a terminal, in a directory he hasn't trusted, the workspace trust dialog appears first. Accepting starts the session, and declining makes Claude Code exit without starting one.

A script is a place where no dialog can appear, so the command exits with the `Workspace not trusted` error instead. The directory has to be one he has already trusted for the scripted launch to avoid that error.